**Spotting admin request and usage dashboard changes**

Disabling or re-enabling kinds of admin requests changes a list, so the Compliance API reports it with string arrays for the before and after states under the type `disabled_admin_request_types`. Visibility of the member usage dashboard is an on-or-off setting, and its change is reported with booleans:

```json
{
  "type": "member_usage_dashboard_visible",
  "current_value": true,
  "previous_value": false
}
```

Values for either type can be null. `GET /v1/compliance/activities` returns these entries as part of a `ClaudeOrganizationSettingsUpdated` activity's `updates`.